# Onboarding Memo: Why Our Java Requests to Claude Spell Out Their Defaults

Welcome to the team. You will notice that our request builders for the Claude API state settings that could sometimes be left out. The reason is that an unstated setting behaves differently from one Claude model to the next.

Take thinking, the reasoning step before an answer. A request with no `.thinking(...)` call meant no thinking at all on Claude Opus 4.7 and Claude Opus 4.8. Send it to Claude Opus 5 and it runs adaptive thinking, where Claude picks when and how much to think, because that model has thinking on by default. On Claude Opus 5.6, Claude Sonnet 5.6 and Claude Opus 5.5, thinking is always on, so omitting the call and sending `ThinkingConfigAdaptive` are equivalent. The control for depth on those three models is effort.

Effort has its own shifting default. Claude Opus 5 starts at `high`, while Opus 5.5, Opus 5.6 and Sonnet 5.6 start at `medium`. Changing only the model string from Opus 5 to Opus 5.6 therefore lowers effort unless the request names a level.

Our pattern puts adaptive thinking and an effort level on one builder, which is how the Java SDK trades cost against quality:

```java
MessageCreateParams params = MessageCreateParams.builder()
    .model("claude-opus-5-6")
    .maxTokens(16000L)
    .thinking(ThinkingConfigAdaptive.builder().build())
    .outputConfig(OutputConfig.builder()
        .effort(OutputConfig.Effort.HIGH)
        .build())
    .addUserMessage("Outline a warehouse restocking plan.")
    .build();
```

For Opus 5.6 the `.thinking(...)` line is optional, and we keep it for readability. The `.outputConfig(...)` line does change behavior, raising effort from `medium` to `HIGH`.